With a filing due tomorrow and thirty references to confirm, outside litigator Ren needs to decide which ones to check before the others. The references came from a gap analysis that the client's in-house team ran.

The cite-check warning in the reg-gap-analysis skill, from Anthropic's claude-for-legal repository, gives an order of work. Each citation carries a source tag showing where it came from, such as `[EUR-Lex]` or `[web search — verify]`. Citations with a `verify` tag carry higher fabrication risk, and the skill says to check those first.

The warning also explains the stakes: "Fabricated or misquoted citations in filed materials have resulted in sanctions." Ren therefore sorts the list by tag, begins with the `verify` items, and then works through the rest, since the warning calls for verifying any citation before relying on it.